**Q: We deploy our Claude Enterprise MCP tunnel with Docker Compose, not Helm. Is the ID and domain review still relevant, and which file gets reviewed?**

It applies to both deployment types, and only the file differs. With Docker Compose the tunnel ID and domain are in `.env`, and with Helm they're in `values.yaml`. Ask an Owner to compare the two values in your file against the tunnel's page in claude.ai. The ID starts with `tnl_`, and the domain looks like `abc123.tunnel.anthropic.com`.

A person has to make this comparison because the stack's setup component can't detect a wrong domain.